**Q: Our instrumentation begins counting once the request body has gone out. Fine for evaluating Claude API message threads?**

No, that clock skips the part that a thread changes. A message thread lets each call after a conversation's first send only its new messages, so what it removes includes the time spent uploading the full history. A timer that starts after the send never sees that time in either version.

Start the clock before the request is sent. The network matters for the same reason: measure over production's uplink, because a different connection won't reproduce the upload time that your real traffic pays. With either mistake, the timing misses the thing that the thread removes.